The `N/total` label exists for an exception in the `/claude-api hillclimb` loop, which scores changes to a Claude-powered app on a fixed eval. The rule is that a round's score is reported only once every case has landed. Partial reads are unreliable, since what looks like a gain or a loss can flip sign when the batch finishes. If a number has to be given before then, it carries this flag, showing completed cases against the total.